**How to set up `bump-plugin-shas` and `scan-plugins` in a workflow**

These steps apply to two of the plugin marketplace CI actions kept in the `.github/actions` directory of anthropics/claude-plugins-community on GitHub. Before depending on them, take into account that the repository's README marks it as deprecated, to be archived and then deleted.

1. Pin every reference. Consumers of these actions must pin `uses:` to a commit SHA. The file `validate-plugins/RELEASING.md` gives the SHA-pinning guidance.

2. Read the README of the action you are adding. Each action has its own README, and that is where its inputs and outputs are documented.

3. For `bump-plugin-shas`, grant `contents: write` and `pull-requests: write`. This action is the maintenance loop of the system. It discovers stale external SHAs, validates inline at the new HEAD, and opens a single pull request. No secret has to be configured for it.

4. For `scan-plugins`, grant `contents: read` and set the `ANTHROPIC_API_KEY` secret. This action is the policy layer, and it carries out a Claude-based safety review of external plugins that have changed. If the key is left unset, the action is a graceful no-op, so the review does not take place.

5. Expect `scan-plugins` to be non-blocking by default. The gate role in this system belongs to a third action, `validate-plugins`.